Priya, a backend developer at a logistics company, sends her first request to the Claude API from a new work laptop. No reply comes back, only an API connection error, and she is about to tell her team that Anthropic must be down.

Her own setup is the better place to look first. A Claude API connection error usually indicates an issue on the user's end, and it is potentially related to the user's firewall, network, or VPN. The word "usually" matters, since a local cause is the common case and not a certainty. Priya should check whether firewall rules or network restrictions are blocking the Claude API endpoint (the address her requests go to), configure those settings to allow the connection, and make sure she isn't on a VPN when the request runs. If she needs further assistance, Anthropic's Support team can be contacted.